**Deciding whether to trust an MCP server**

Before connecting Claude Code to a Model Context Protocol (MCP) server, a user should consider who built it. Anthropic encourages two options: servers that users write themselves and servers whose providers they already trust. No MCP server is managed by Anthropic or put through a security audit by Anthropic. What Anthropic does do is check connectors against its listing criteria, and this happens before a connector is added at https://claude.ai/directory, the Anthropic Directory.